An operations analyst watching a repricing run notices that Claude sends a separate call for every received swap leg and wonders why they are not bundled. Some of the swaps in scope may sit in accounting periods that have already been locked. The tres-asc845-swap-reprice-skill, from the TRES Finance plugin for Claude Code, tells Claude to execute the `setManualFiatValue` mutation one subtransaction at a time rather than in a batch. The skill's stated reason is to handle locked-period errors gracefully.

After the user confirms the plan, Claude takes the variables from `reprice_mutations.json` and runs `setManualFiatValue` for each inflow subtransaction individually. If one of them falls in a locked period, Claude warns the user about it.